**Before I commit to a design: what's the release status of GitHub support in Claude Managed Agents, and where is it offered?**

GitHub access in Claude Managed Agents is in beta, and that status holds on every model. Requests need the beta header `managed-agents-2026-04-01`. Beta headers are how Claude Platform gives access to experimental features and new model capabilities before they join the standard API.

The capability is delivered through the Managed Agents API on three platforms, in beta on each:

- Claude API
- Claude Platform on AWS
- Claude Models on Google Cloud (Anthropic managed)

Picking a different model or a different one of these platforms doesn't take you out of beta, so plan on the `managed-agents-2026-04-01` header in every case.